**Q: If I ask Claude, with the Zoom plugin installed, to put a meeting inside my app, how does the skill tell it to choose between the SDK and plain meeting links?**

The Zoom plugin's `build-zoom-meeting-sdk-app` skill (in anthropics/knowledge-work-plugins) has a rule for this, headed "Hard Routing Guardrail (Read First)". When a user asks to embed or join meetings inside their app's UI, the skill tells Claude to route to a Zoom Meeting SDK implementation.

It also tells Claude not to switch to a REST-only meeting link flow, with one exception: the user explicitly asks for meeting resource management or for browser `join_url` links. A request to embed a meeting in an app's interface therefore stays on the Meeting SDK path unless you ask for one of those two things.